**Troubleshooting: a Claude Team plan member has hit a usage limit**

*Symptom.* One person on a Claude Team plan has used up the usage included with their seat, while colleagues are still working in Claude normally.

*Cause.* This is how the plan is designed. Team plan limits belong to each member separately and are not drawn from a common pool. A member who reaches their seat's included limit leaves everyone else's limits unchanged, and the rest of the team can carry on.

*What doesn't work.* A colleague with plenty of allowance left can't pass it along, because limits can't be transferred or shared between members. Borrowing that colleague's seat isn't an answer either: every seat is for one named individual.

*What to try.*

1. **Check the weekly reset time.** Open Settings > Usage to see the next reset. On both Standard and Premium seats, weekly limits reset at a fixed weekly time assigned to the account. The day and time don't move based on when the member starts using Claude or when the subscription began, and every cycle brings the full weekly allowance.
2. **Use a limit reset, if the member has one.** A limit reset returns the five-hour session limit or the weekly usage limits to full. This option applies only to members who hold one.
3. **Ask the organization about usage credits.** A Team organization can enable usage credits, which it pays for in advance. With credits enabled, members on any seat type can keep working in Claude, Cowork and Claude Code after their included limits are reached.